**Why an always-on agent feels continuous**

An always-on agent manages context across sessions and acts without direct supervision. William Hu's Claude Platform guide "Building always-on agents" (November 13, 2026) describes its architecture as five primitives: an event inbox, timers, memory, permissions and an outbox. The inbox holds events that are ready to start a run, timers hold follow-ups and schedules until they are due, and the outbox holds outgoing messages until they are delivered. A run is one period of work, in which the agent receives an event, completes its task and saves information about what happened.

According to Hu, the five primitives form a cycle, and two paths close the loop. On the first path, a run sets a timer, and that timer wakes the agent again later. On the second, the user replies to a message from the agent, and the answer comes back as an event in the inbox. Either way, the end of one run can set up the start of another.

This loop accounts for the name. The guide explains that every individual run is brief, while the cycle itself keeps going indefinitely, and that this is what makes the agent feel like it is always on. Between runs the agent is asleep.

The guide's description of a custom build has every run start with an event from the inbox, but a build on Claude Managed Agents has a different path for scheduled work. There, a scheduled deployment starts a session (the transcript of messages and tool calls that a run works inside) directly, without going through the inbox.